A finance analyst modelling an acquisition wants to know how durable the target's revenue is: which contracts roll over on their own, and which ones a customer can end without giving a reason.

Two columns in the "M&A Diligence — Standard" schema handle this. The schema belongs to the tabular-review skill of the corporate-legal plugin in Anthropic's claude-for-legal repository. `auto_renewal` classifies the renewal cycle as none, annual, fixed_period or evergreen. `termination_for_convenience` records who can terminate without cause: none, either_party, target_only or counterparty_only.

```yaml
- id: auto_renewal
  label: "Auto-Renewal"
  type: classify
  options: [none, annual, fixed_period, evergreen]
  prompt: "Does the agreement auto-renew? On what cycle?"

- id: termination_for_convenience
  label: "Termination for Convenience"
  type: classify
  options: [none, either_party, target_only, counterparty_only]
  prompt: "Can either party terminate without cause? Who?"
```

A customer contract marked `counterparty_only` or `either_party` is one the customer can exit without cause.